**Q: Customers already have EFS through us. Doesn't that mean any admin can connect the employee org?**

I figured the hard approval was behind us, and I administer the organization our staff use.

**A:** Your customers having Enterprise Frontier Safeguards (EFS, in beta) doesn't relax the requirement. Whoever does the linking must be an admin of the organization that carries your customers' traffic and of every organization being linked to it. Admin rights on only the internal organization (the separate one for staff use of Claude) aren't enough.

Find a colleague who is an admin of both organizations and ask them to make the link, keeping in mind that it can't be undone. Once it exists, you can set up EFS yourself in the Claude Console.